# Two keys named allowFrom in the iMessage plugin's config

The iMessage channel plugin for Claude Code (repository `anthropics/claude-plugins-official`) uses the name `allowFrom` at two levels of `~/.claude/channels/imessage/access.json`. This fragment shows both:

```json
{
  "allowFrom": ["+15551234567", "friend@icloud.com"],
  "groups": {
    "iMessage;+;chat123456789012345678": {
      "requireMention": true,
      "allowFrom": []
    }
  }
}
```

The first is the top-level allowlist. It is an array of handle addresses, the identifiers iMessage uses for senders: a phone number in `+country` format or an Apple ID email. Senders listed there are allowed to reach the assistant.

The second sits inside `groups`, the object that lists the group chats in which the assistant participates. Each entry is keyed by a chat GUID of the form `iMessage;+;chat…` and carries `requireMention` alongside its own `allowFrom`. If `groups` is an empty object, the assistant handles direct messages only.

| | Top-level `allowFrom` | Per-group `allowFrom` |
| --- | --- | --- |
| Location | Root of the file | Inside one entry of `groups` |
| Purpose | Names the handles allowed to reach the assistant | Restricts which senders can trigger the assistant in that group |
| Set by command | `/imessage:access allow <address>` | `--allow addr1,addr2` on `group add` |
| When empty | Under the default `allowlist` policy, nothing from another sender passes until a handle is added | Any member can trigger, subject to `requireMention` |

The last row is where the two differ most. An empty per-group array opens triggering to every member of that chat. It does not lift the mention requirement, though: when `requireMention` is `true`, a member's message must still match one of the regexes in `mentionPatterns`.